**Q: Agent's heading the wrong way mid-run. How does the user stop or redirect it? Claude Agent SDK.**

Use streaming input. It is the Claude Agent SDK's option for interrupting the agent mid-task, whether that means sending a cancel signal or changing direction while Claude is working. The `canUseTool` callback plays a different role: it fires when Claude makes a tool call that needs approval, or when Claude asks a clarifying question through the `AskUserQuestion` tool. In both of those cases Claude starts the exchange. When the user is the one who wants to step in, for example after noticing that Claude is refactoring the wrong module, streaming input is the feature to build on.